A student intern, Felix, is helping to modernize a library catalog system and wants to begin rewriting code immediately after the codebase is mapped. His mentor asks him what has to come first.

The Code Modernization plugin for Claude Code has a stage order, which its `modernize-status` command uses to pick the next step:

1. preflight
2. assess
3. map
4. extract-rules
5. review, when rules are flagged for a person
6. brief, the plan, which needs approval
7. the brief's Phase 1 command: `transform`, `uplift` or `reimagine`
8. `verify`, for what was built
9. `harden`

After map, Felix still has extract-rules ahead, a review if any rules are flagged, and a brief that must be approved before the Phase 1 command.